**The `directory_connector_id` path parameter**

`directory_connector_id` is the string path parameter of Set Connector Request Block, `POST /v1/organizations/connector_request_blocks/{directory_connector_id}`, in the Claude API's beta Connectors API for Claude Enterprise organizations. Its value is the ID of the connector's listing in the connector directory, which has the prefix `mcpd_`. The same ID appears as `directory_connector.id` on Connector Requests and on Connector Request Blocks.